**Handoff letter: why our travel agent has a `send_to_user` tool**

Hi Noor,

You asked about the extra tool in the booking agent that you're inheriting. The agent calls the Claude Messages API with async tools: fare searches take minutes, so we answer them with a `tool_result` of `status: "running"` and send the fares when they're ready.

Picture flights coming back while hotels are pending. Claude may describe the flights and then call `wait`, the wait tool, for the hotels. That description precedes a tool call, and some models can return such text in a `thinking` block. With `thinking.display` at its default on those models, the block has no content, and the traveler sees no report.

`send_to_user` gives the report another route. We took it from Anthropic's sample tool, which isn't specific to one model. The system prompt carries the matching instruction:

```text
When you report on one search while another is still running, use send_to_user.
When no call is running, reply in ordinary text.
```

Keep the tool in `tools` from the very first request, just like the wait tool.

Don't promise the product team perfect delivery. This tool, together with Anthropic's recommended text for answering a `wait` call, improves the odds that we receive Claude's report or reply. Claude can still write something and go straight to `wait`. If you move to Claude Fable 5, that recommended text does less there than on the other models.

One more detail about the system prompt: ours may not be the whole of it. Because the wait tool is declared, the API might add a short paragraph. It isn't counted in input tokens, unlike the text that the API adds to running and late results, but it does use part of the context window. We neither write nor parse it.

Sam